**New to this: if lots of customers share one container running the Claude Agent SDK, which folders do I have to split up per customer?**

Two directories need to be separate for each tenant. The first is the config directory: set `CLAUDE_CONFIG_DIR` in the `env` option to a per-tenant path, so tenants do not share the global config file `~/.claude.json`. The second is the working directory: pass a per-tenant path as `cwd` explicitly on every `query()` call, since sessions otherwise inherit your application's working directory. This applies to both the TypeScript and Python versions of the Claude Agent SDK. Build both paths so that no other tenant can read them.